**Q: When did Pressmaster start using Claude, and what drew the team to it?**

Pressmaster, a startup that produces thought leadership content for founders and executives, was an early Claude adopter. It started using the models in 2023, before API access was available. Speaking of the Claude models of that period, CEO and co-founder Raoul Plickat said: "Even in those very early stages, we noticed that Claude had something unique when it came to content quality and depth." He added: "It gave us a level of confidence in AI-generated content that we had not experienced with other models at the time." Anthropic's case study notes that this quality gap mattered more than any other consideration, since Pressmaster's value depends on output that reads as authentically human.